**Q: Wiz writes everything in Go, so I assume it just picked up an existing Go package to read PDFs. Isn't that a solved problem?**

Not by Wiz's account. The cloud security company's entire codebase is in Go, but Anthropic's Wiz customer story says that no adequate Go library existed for parsing PDF files. The PDF specification is decades old and has hundreds of different implementations across applications and devices, which makes comprehensive parsing extremely complex.

Liron Levin, a software engineer on Wiz's Data Security Posture Management team, described it this way: "If you go to Reddit or any other blog, you will see tons of questions like 'how do I solve this in Go?' and they will tell you, you can't." Wiz later used Claude Code to port the Python library pypdf to Go.